**Can I ask Claude how my outreach is performing once Unify is connected? I assume it does reporting as well as prospecting.**

That assumption is correct. The Claude marketplace listing for the Unify plugin says that after running your outbound, you can "ask what's working." It names three things to ask about: reply rates by sequence, rep activity, and conversion. Reply rates by sequence let you compare outreach campaigns, while rep activity concerns the work of your sales representatives. One of Unify's suggested prompts is a reporting question of this kind: "Show me the breakdown of tasks completed by reps over the last 30 days."